**How do we keep our OpenTelemetry export once Claude Code is managed from the Enterprise Admin Console? Today it's all environment variables.**

The `CLAUDE_CODE_ENABLE_TELEMETRY` variable and the `OTEL_` variables move to the console's **Telemetry & updates** page, where you fill in **OTLP endpoint** and the other OTLP fields. Watch for one case before you remove the variables: if your collector requires a token and some sessions don't use your organization's connection, set an **OTLP headers helper script** first. If you keep managed settings beside the console, leave the variables there until each computer has Claude Code 2.1.331, or 2.1.336 where the computer uses `allowedAdminConsoleOrgUUIDs`.